All three services of the local MCP tunnel test stack, namely `mcp-proxy`, `cloudflared` and `hello-mcp`, launch together rather than one by one. This is the Docker Compose setup from the Claude Platform quickstart for MCP tunnels, a research preview feature. Allow the containers a few seconds, and repeat any log check that comes back empty. Operating system makes no difference to the step: a macOS or Linux shell and Windows PowerShell each run the same line, `docker compose up -d`.